**The `commands` object in a Claude Code `plugin.json`**

The `commands` key of a Claude Code plugin manifest (`plugin.json`) can be an object whose keys are command names and whose values are definitions. A definition uses `source` to point to a file that holds the command, or `content` to write the command inline. Both definitions below also carry a `description`.

```json
"commands": {
  "status": {
    "source": "./commands/status.md",
    "description": "Show the current deployment status"
  },
  "about": {
    "content": "Explain what the deploy-tools plugin provides.",
    "description": "Describe this plugin"
  }
}
```

Here `status` comes from a Markdown file, while the text of `about` appears in the manifest itself.